`SessionEnd` is the Claude Code hook event to use for cleanup logic that should run when a session ends. Add the hook in `settings.json`, under the `"hooks"` key where project and user hooks are defined. With no `SessionEnd` hook configured, the cleanup never runs at session end. Running `/hooks` shows the active hook configurations, so you can confirm that the hook loaded.